**A coworker keeps mentioning "Claude Desktop." Isn't that just his way of saying claude.ai open on a computer?**

No. Claude Desktop is the name of a distinct interface for accessing Claude, and Anthropic counts it separately from Chat, the interface found at claude.ai. Your coworker is most likely naming the product he uses.

It helps to see where it fits among the other options. Besides Claude Desktop, you can reach Claude through Chat (claude.ai), Claude for iOS, Claude for Android, and the Claude Console / API, for five interfaces in total. One practical detail is that Claude Desktop can be opened with a link.